**How do I tell Claude that a file edit failed on my side?**

*I'm wiring up the text editor tool on the Claude API. When my code can't carry out a command, do I raise an exception or what?*

Report the failure back to Claude in the conversation. The text editor tool (`str_replace_based_edit_tool`) is client-side, so your application runs each command and owns the outcome. Send a `user` message holding a `tool_result` block with three things: the `tool_use_id` matching the `id` of Claude's `tool_use` block, a descriptive error string in `content`, and `"is_error": true`.

```json
{
  "role": "user",
  "content": [
    {
      "type": "tool_result",
      "tool_use_id": "toolu_01A09q90qw90lq917835lq9",
      "content": "Error: Permission denied. Cannot write to file.",
      "is_error": true
    }
  ]
}
```

Missing files, failed replacements and permission problems all use this one shape, and only the error text changes.